**Q: I keep seeing a "3-statement-model" skill in Anthropic's financial-services repo. What does it do, and when does it kick in?**

It completes integrated financial model templates, linking the Income Statement (IS), Balance Sheet (BS) and Cash Flow Statement (CF) properly to one another. The file is `plugins/agent-plugins/model-builder/skills/3-statement-model/SKILL.md` in the GitHub repository anthropics/financial-services.

Requests to fill in, complete or populate a 3-statement model template trigger it. That covers filling out a template, populating a model with data, finishing a partially filled IS/BS/CF framework, and linking the statements within an existing template structure. As with everything in that repository, the result is draft analyst work product for review by a qualified professional.